Before rewriting his checking code, Diego should read the rest of the error line. He built a Claude Code mod whose `tool.call` hook checks actions, and Claude Code logged `call refused`, one of two lines (the other is `result withheld`) it writes when it can't copy a value to or from such a hook. The detail inside the line decides his next step. If it includes `could not be given its argument`, his hook never ran, and he should leave the hook unchanged. If it includes `is not plain data: nesting deeper than 28000 levels`, the values his hook returns or passes on are nested too deeply, and the fix is to reduce that nesting. The same two readings apply to a `result withheld` line.